Handing a new document to a Claude Managed Agents (beta) session that is already open takes two calls in Go. First, `client.Beta.Files.Upload` stores the file and returns its ID. Second, that ID is linked to the session, producing a resource whose own ID looks like `sesrsc_01ABC...`. The linking method in the Anthropic Go SDK is `client.Beta.Sessions.Resources.Add`.

```go
file, err := client.Beta.Files.Upload(ctx, anthropic.BetaFileUploadParams{File: csvFile})
if err != nil {
    panic(err)
}
resource, err := client.Beta.Sessions.Resources.Add(ctx, session.ID, anthropic.BetaSessionResourceAddParams{
    BetaManagedAgentsFileResourceParams: anthropic.BetaManagedAgentsFileResourceParams{FileID: file.ID},
})
if err != nil {
    panic(err)
}
fmt.Println(resource.ID)
```